**Q: The litigation-legal matter briefing has a "risk re-assessment check". I take it that means Claude decides what the new risk rating should be?**

No. The `matter-briefing` skill in Anthropic's claude-for-legal repository labels that section "A prompt, not an answer." It puts three questions to counsel. The first is whether the matter's `risk:` rating still fits or the case has moved. The second is whether the `materiality:` category still matches, since new facts might push toward reserve or disclosure. The third is whether the matter needs a new stakeholder; the skill's example is the CISO (chief information security officer) becoming relevant after a discovery development. Counsel supplies the answers.